**`RESOURCE_MIME_TYPE`**

`RESOURCE_MIME_TYPE` is a constant exported by the JavaScript MCP Apps SDK from `@modelcontextprotocol/ext-apps/server`. Its value is `text/html;profile=mcp-app`, the MIME type that an MCP App resource (the `ui://` resource holding the UI's HTML) must have. The `registerAppResource` helper sets this type, and the constant also appears in the returned contents. Here `DICE_UI` is the `ui://` URI and `DICE_HTML` is the markup:

```js
registerAppResource(server, 'Dice view', DICE_UI, { description: 'Interactive view for roll_dice' }, async () => ({
  contents: [{
    uri: DICE_UI,
    mimeType: RESOURCE_MIME_TYPE,
    text: DICE_HTML,
    _meta: { ui: { csp: { resourceDomains: ['https://unpkg.com'] } } },
  }],
}));
```